**Claude Opus 5.5: token counts from one inventory-agent run**

Claude Opus 5.5 produced these per-turn totals in a single run of Anthropic's inventory agent, a Claude API program that looks up shop records with one tool and uses adaptive thinking:

| Turn | Output tokens | Of which thinking |
|---|---|---|
| First question, about MUG-7 | 595 | 99 |
| Follow-up, about MUG-9 | 733 | 148 |

Each row sums all the requests in that turn. The numbers describe one run only.